**Questions and Answers on the Teamwork Graph and General Tools in Atlassian's Claude Connector**

**What role does the Teamwork Graph play?**
The Claude marketplace listing for Atlassian says that its Rovo MCP Server, the server behind the connector, leverages Atlassian's open, interoperable Teamwork Graph foundation. The same description credits the server with helping teams tap into structured enterprise knowledge wherever they work, all while preserving data privacy. These are the listing's own claims about the product.

**Which tools carry the Teamwork Graph name?**
Three do: `getTeamworkGraphContext`, `getTeamworkGraphObject` and `addTeamworkGraphContext`.

**Are there other single tools outside the Jira and Confluence groups?**
Yes. The listing includes `search`, and for Loom it includes `getLoomVideo`.

**Which tools are not named for any one app?**
The general tools begin with `atlassianUserInfo` and `getAccessibleAtlassianResources`, followed by `discover`. Three more share the "execute" prefix: `executeRead`, `executeWrite` and `executeDestructive`.

**How does Claude reach tools for Bitbucket or Goals?**
Those tools are outside the core set. Claude directly sees core tools for Jira, Confluence, Loom, Rovo Search and the Teamwork Graph, and it can discover further tools on demand for Bitbucket, Goals, Projects, Teams, Focus and Talent.

**Who decides whether destructive operations are possible?**
The organization admin does, through the Rovo MCP server settings, which govern the read, write and delete operations on offer. Without the admin enabling them, the Jira delete and project-administration tools remain off.